# Support reply: "My retry loop never gets a compaction summary"

**Ticket.** "Our data-labeling assistant uses `claude-opus-5-6` on a Claude API message thread with the `compact_20260112` edit (betas `message-threads-2026-08-12` and `compact-2026-01-12`). At the token trigger we sometimes get a `compaction` block with `content: null`. We resend and get `null` again. Other times our handler doesn't fire at all. It runs `if response.stop_reason == "compaction"`."

**Reply.** These are two separate problems.

The handler stays silent when safeguards block the summary, because `stop_reason` is then `"refusal"`. The `compaction` block is still in the response, so branch on the block:

```python
block = next((b for b in response.content if b.type == "compaction"), None)
no_summary = block is not None and block.content is None
```

Resending is a valid response to a missing summary, provided the request is the same one. For a continue request, that includes the same `previous_message_id`. Each resend makes the API run another summary call, and that call might fail again, for example when the request has `tools`. After a `"refusal"`, the same request might be refused again, so prefer one of the other two routes: write the summary yourself, or send the full conversation without `thread`.

Your async tools limit the first route. A call is running while its latest `tool_result` block before the `compaction` block has `status: "running"`. During that time, don't write your own summary. A thread begun from it wouldn't contain the call, so the later results would have nothing to answer. Resending the request or going without `thread` both keep the call. If a call is running and the stop was a refusal, go without `thread`.